How warm does a condolence-note draft sound? A funeral-home software vendor using the Claude API lets a judge model rate tone, and is about to rewrite prompts based on those ratings without ever comparing them to a person's view.

The missing step is calibration against human labels. Have a human label a few dozen cases independently, run the LLM judge on the same cases, and report how often the two agree.

Read the number on clear-cut cases. Agreement well below about 90% there means the judge prompt needs another iteration before its scores can steer any change to the product.

The figure has a second use. Tone is a taste metric, and the reported agreement is what lets a cautious product owner trust a judge-graded taste metric at all.